**Requirements for Claude Code cloud sessions**

A Claude Code cloud session, which by default runs commands and file edits in an Anthropic-managed VM, has two prerequisites:

- **Subscription**: a Claude subscription.
- **GitHub**: a connected GitHub account, for working in a GitHub repository.

The second has an exception. When you launch from the CLI with the `--cloud` flag, a GitHub account is unnecessary if Claude Code bundles and uploads your local repository.